**Can a thread fail right after I send an answer, before the agent does anything with it?**

Yes. In a Claude Managed Agents session (beta) with async tools, where the agent makes its tool calls from scripts, one kind of stop can arrive while the server is starting to run a thread again. It is an `exhausted` error from outside a model request, meaning a `session.error` event whose `retry_status` has the type `exhausted`. On the primary thread, this is also the one kind of stop at which your next message normally ends scripts.

The restart case applies to any thread, and it can come immediately after your answer or message. The usual rule about a message ending scripts doesn't apply to it. The thread goes idle with either `requires_action` or `retries_exhausted`, depending on its state.